Whenever Ben wants to check on another Claude Code task, he opens a second terminal tab, and by afternoon he has a dozen of them. He'd like to hop between conversations in the one window he's already using.

Claude Code has a shortcut for this. In a session he started in that terminal, Ben presses `←` on an empty prompt. The session moves to the background, where it keeps running, and agent view opens with that session's row selected. Agent view is the research-preview screen, also opened with `claude agents`, that lists all background sessions, so from there he can open any other one.

His colleague, who keeps triggering the switch by accident, can turn the shortcut off with the `leftArrowOpensAgents` setting in `/config`.